"Can you send me the state file?" asks a contractor who is helping a museum-ticketing company debug its infrastructure code. The company's developer manages the Claude Platform organization with the Anthropic Terraform provider (in beta) and wants to know what the contractor would see.

State is the plain-text record that Terraform keeps of what you configure. For organization resources, it holds:

* The layout of your workspaces and service accounts
* Your federation issuers and rules
* The identifiers of your encryption keys
* The endpoint URLs and header names of your OpenTelemetry destinations

If the configuration uses the `anthropic_organization_user` or `anthropic_organization_users` data source, members' names, emails, and roles are there too.

The state for these organization resources holds no secrets. It does show which people and which service accounts can act in the organization, and the contractor would learn that by reading the file.